Creating or managing a Zoom app, asking a development question and getting official support each happen at a different address. App creation and management take place at marketplace.zoom.us, the App Marketplace; questions go to devforum.zoom.us, the Developer Forum; and official support comes from devsupport.zoom.us. These destinations are given in the resource links of `build-zoom-team-chat-app`, the Zoom Team Chat skill of the Zoom plugin in `anthropics/knowledge-work-plugins`.